# Code review: a Python log that pairs Claude's search queries with their results

The function under review reads the parsed `data` payloads of a streamed Messages API response that uses the web search tool.

```python
import json

def log_searches(events):
    ids, text = {}, {}
    for e in events:
        if e["type"] == "content_block_start":
            block = e["content_block"]
            if block["type"] == "server_tool_use" and block["name"] == "web_search":
                ids[e["index"]] = block["id"]
                text[block["id"]] = ""
            elif block["type"] == "web_search_tool_result":
                query = json.loads(text[block["tool_use_id"]])["query"]
                print(query, [r["url"] for r in block["content"]])
        elif e["type"] == "content_block_delta" and e["index"] in ids:
            if e["delta"]["type"] == "input_json_delta":
                text[ids[e["index"]]] += e["delta"]["partial_json"]
    return len(ids) * 0.01  # search fee in USD
```

**Approved: the pairing.** A search call begins as a `content_block_start` holding a `server_tool_use` block with an `id`. The query follows as JSON text in `partial_json`, inside an `input_json_delta`, so parsing it with `json.loads` is right. Results open in a later `content_block_start` as a `web_search_tool_result`, whose `tool_use_id` leads back to the call. Claude's cited response comes afterward.

**Change requested: the list comprehension.** It assumes `content` is a list of `web_search_result` items with `title` and `url`. When a search fails, `content` is a single `web_search_tool_result_error` object, so check for that case first.

**Change requested: the return value.** The rate is correct for the Claude API, where 1,000 searches cost $10 USD and the number of results does not matter. The count is wrong, because `len(ids)` includes calls that ended in an error, and those are not billed. Subtract them.

**Suggestion.** The API reports the number of searches a request ran in the response's `usage`, next to the token counts, as in `"server_tool_use": {"web_search_requests": 1}`. Store that value with each log entry.